Your bookkeeping agent clicks "Export invoices" on a supplier portal. The click returns at once, but the file keeps arriving while Claude takes other actions, and you need a way to link the start to the finish.

The browser use tool (`browser_toolset_20260801`) handles this through `state_changes`, the list of side effects inside the `browser_state` block that your application adds to tool results. You assign each download a `download_id`, such as `"dl-1"`, and reuse it so that entries on different results refer to the same file.

Downloads run asynchronously and can span several results, so there are three event types: `download_started`, `download_completed` and `download_failed`. For a slow invoice export, the click's result reports `download_started` with `dl-1`. A later result, perhaps a `screenshot`, reports `download_completed` or `download_failed` under that same identifier.